# Dialogue: adding a chart to a hillclimb in the `claude-api` skill

Two developers are extending a hillclimb, a round-by-round search for changes that raise an eval score. They use the lite report and want a chart on a separate, hand-written HTML page.

**Priya:** I'll add a script tag for a charting library from a CDN.

**Tomás:** The page loads nothing from the network: no CDN scripts, fonts or images. That way it opens from `file://` and the eval data stays on the machine. It also declares this policy:

```html
<meta http-equiv="Content-Security-Policy"
      content="default-src 'none'; script-src 'unsafe-inline'; style-src 'unsafe-inline'; img-src data:">
```

**Priya:** If I write no remote URLs, what does the tag add?

**Tomás:** It covers what you embed. Your own code may be clean, but the policy stops embedded content from fetching anything too. Images go in as `data:` URIs under it.

**Priya:** The app we're testing answers some cases with SVG. Can I paste that into the body?

**Tomás:** Model-written SVG appears only through an `<img>` element. Given the policy, its `src` is a `data:` URI.

**Priya:** For the chart points, I'll copy the scores from my terminal.

**Tomás:** Never type a number in. The generator computes each one from `results.jsonl`, `_state.json` for the split and the best variant, `errors.jsonl` and `vN/change.*`.

**Priya:** Is one average over all attempts fine?

**Tomás:** Use the report builder's method. Average each case over its reps (repeated attempts) with status ok, and then average across cases. That keeps your chart in agreement with `report.html`.